Before a quarterly cleanup, an operations lead named Ingrid wants to know when one of her team's skills was made and when it last changed. She also asks what else Terraform can tell her about it.

The Anthropic Terraform provider (public beta) answers through its `anthropic_beta_skill` data source, which has six read-only attributes: `created_at`, `display_name`, `id`, `latest_version_id`, `source` and `updated_at`. The two that Ingrid needs are strings holding ISO 8601 timestamps. `created_at` records when the skill was created, and `updated_at` records when it was last updated. Since all six are read-only, she references them and does not set them.

```hcl
data "anthropic_beta_skill" "triage" {
  skill_id = var.skill_id
}

output "skill_created" {
  value = data.anthropic_beta_skill.triage.created_at
}

output "skill_updated" {
  value = data.anthropic_beta_skill.triage.updated_at
}
```